**Q: I figured the prior-auth skill in anthropics/healthcare would verify the provider first, then check diagnosis codes, then look up the policy, each waiting on the one before. Is that the order?**

No, the three checks are not chained. Step 2 of the Intake & Assessment subskill, titled "Parallel MCP Validation", tells Claude to run the NPI lookup, the ICD-10 validation and the CMS coverage policy search in parallel for efficiency. Each connector call has a status message before and after it. For the diagnosis codes, for example, the skill displays "Validating diagnosis codes via ICD-10 MCP Connector..." beforehand and "ICD-10 MCP Connector completed successfully - [N] codes validated" after a successful call.